After a reorganization, a finance director now approves large vendor renegotiations that a colleague used to sign. The legal team is about to switch on scheduled renewal alerts, and she asks how the system will know to send those cases to her.

In the Renewal Watcher template from anthropics/claude-for-legal, the `deadline-calculator` worker reads the playbook's escalation matrix, which records who approves what. From it, the worker decides whether to set `escalation_needed: true` and whom to route to. The `alert-writer` worker loads the `escalation-flagger` skill for formatting. Because routing depends on the matrix, the README says to confirm before enabling scheduled runs that it reflects current approval authority. Its examples are who signs off on letting an auto-renewal lapse and who signs off on a renegotiation above a dollar threshold. The team should update the matrix with her role first.